Picking out one cell in a spreadsheet is a precise piece of desktop work, and complex spreadsheet operations might take Claude (for example Claude Sonnet 5) more than one attempt even with the right technique. Modifier-key combinations are one part of that technique. The other part is the pair of fine-grained mouse actions in Claude's computer use tool, which are named `left_mouse_down` and `left_mouse_up`.